"My handler never fires," writes the developer of a podcast show-notes tool. Events are reaching her Ruby loop, yet the line `if event.type == "agent.message"` is false for every one of them.

The cause is the type of the value. In the Ruby SDK for Claude Managed Agents (the `client.beta` namespace), an event's `.type` is a Symbol. It matches `:"agent.message"` and does not match the string `"agent.message"`. The usual loop uses `case` with `in` patterns written as Symbols, plus an `else` branch that ignores the event types the program does not handle.

```ruby
stream = client.beta.sessions.events.stream_events(session.id)

stream.each do |event|
  case event.type
  in :"agent.message"
    event.content.each { |block| print block.text }
  in :"session.status_terminated"
    break
  else
    # ignore other event types
  end
end
```

After she added the leading colon, the comparison matched the agent's messages.